**Amendment 3: float formatting**

Amendment 3 of the run1-toml difference report, in Anthropic's code-migration-kit-with-claude-code repository, proposed a float-formatting row for rulebook section S2, because Python's `str(float)` does not match JavaScript's `String(number)`. The row would mandate these spellings for non-finite values:

```
nan
inf
-inf
```

The report described this as a closed-form mapping that matches Python and TOML exactly, so no TODO marker would be permitted for it. Remaining exponent-form divergences, such as `1e-05` versus `0.00001`, would be enumerated as accepted-with-marker.